**Q: Can the agent run scripts against a mapped network drive in Claude Desktop on 3P (Windows), or only read files?**

It can run scripts when the timing is right. In Claude Desktop on third-party (3P) on Windows, if the drive was already mapped and reachable at the moment the sandbox started, the sandbox (the VM where the agent runs code) mounts the attached folder alongside your local folders. File tools and shell commands then both work in that folder.

A folder below a DFS link is the exception. Shell commands never reach an attached folder of that kind, however early the drive was mapped, although file tools still work there. For tasks, also avoid attaching any network folder that Windows keeps available offline through Offline Files, where a shell command can delete files.